**Saving about 10 seconds of cold start on Vercel**

About 10 seconds can be cut from cold start in the Vercel self-hosted sandbox quickstart (anthropics/claude-quickstarts) by bundling the runner script `runner/runner.mjs` with esbuild and uploading that bundle to the sandbox. The delay it targets is the 15 to 25 seconds that pass before the webhook function responds. Although the runner itself runs detached, the function still has to get through three steps in that window: `Sandbox.create()`, `writeFiles()` and `npm install`.